Turning off learning of draft preferences in Claude for Outlook, part of Claude for M365, leaves existing data in place. The feature, which is off unless Anthropic turns it on, builds preferences from a user's edits to drafts. Once it is turned off, edits and draft preferences already saved on the device are not deleted, and a summary already added to the Instructions field is not removed. The user can delete that summary in Settings.